**Worked example: adding a tracking ID to a Component View join**

Suppose a team embeds Zoom meetings in its web application with the Meeting SDK for Web, using Component View, and wants to recognize a returning participant. The Meeting SDK Web reference in the partner-built Zoom plugin, from Anthropic's knowledge-work-plugins repository on GitHub, handles this with a tracking ID, a string that identifies a user across sessions.

First the team chooses the identifier. The reference recommends consistent IDs across sessions, so a user who joins on Monday and again on Thursday should be given the same value both times. It also warns against including sensitive data in tracking IDs, and the team checks its chosen value against that warning.

Next comes the join call. In Component View, `trackingId` sits in the options object of `client.join`, next to `sdkKey`, `signature`, `meetingNumber` and `userName`:

```javascript
await client.join({
  sdkKey: SDK_KEY,
  signature: signature,
  meetingNumber: meetingNumber,
  userName: 'User Name',
  trackingId: 'your-tracking-id-here'
});
```

The team replaces the placeholder `'your-tracking-id-here'` with the identifier for the user who is joining.

After the meetings, the team looks for the value. According to the reference, tracking IDs turn up in three outputs: webhook payloads, dashboard analytics and meeting participant reports.

One practice from the reference remains, which is to document the tracking ID schema. The team writes down how its IDs are formed.